**My understanding is that suing over patents can cost an entity its patent license under the Claude for Financial Advisors CLA, even through a counterclaim. Do I have that right?**

You do. Section 3 of the Individual Contributor License Agreement (CLA) v2.2 for Anthropic's Claude for Financial Advisors project addresses any entity that institutes patent litigation against the contributor or any other entity, including a cross-claim or counterclaim in a lawsuit. The clause applies when the suit alleges that the contribution, or the Anthropic product it was contributed to (the "Work"), constitutes direct or contributory patent infringement. Any patent licenses granted to that entity under the agreement for that contribution or Work then terminate as of the date the litigation is filed.